An estimator at a make-to-order fabrication shop wants his quotes to reflect what past jobs really cost. His opening request is broad: "Connect our ERP."

Step 2 of the `custom-connector` skill in the Claude for Manufacturing plugin scopes the need before looking at access, because it treats that request as unbounded and unbuildable. One data flow is buildable. The skill's own example fits the estimator's case: "Pull closed work orders with actual cost, so `quote-build` has real cost history", where `quote-build` is another skill in the plugin. A scoped need says what data comes out or what action goes in, how often, and which skill it serves. According to the skill, scope is what keeps the work to an afternoon instead of an engagement, and later on it builds only what Step 2 scoped.